A marketing coordinator runs product webinars and wants her company's Zoom App to work there, with speakers getting more features than the audience. Her developer asks how webinars differ from meetings.

The Zoom Apps SDK reference in the partner-built Zoom plugin, kept in Anthropic's knowledge-work-plugins repository, says the `inWebinar` running context is similar to `inMeeting` (the meeting sidebar) but for webinars, and is initially available only to the host and panelists. The roles differ too: in a webinar, `getUserContext()` returns `'host'`, `'panelist'` or `'attendee'`. The plugin's example branches on the attendee role to give attendees limited functionality, using `configResponse`, the result of `zoomSdk.config()`:

```javascript
if (configResponse.runningContext === 'inWebinar') {
  const user = await zoomSdk.getUserContext();
  // role: 'host' | 'panelist' | 'attendee'
  if (user.role === 'attendee') {
    // Limited functionality for attendees
  }
}
```